`/fix` is one of five slash commands in Accessfy Accessibility Checker – WCAG 2.2, a plugin in the Claude marketplace. It fixes an Accessfy finding, meaning an accessibility problem that Accessfy has reported, in the file that is open in the user's editor. The fix draws on the element evidence from the page.

```
/fix
```